**Glossary: terms for letting Claude Opus 4.8 work on a screen**

**Computer use.** The capability through which Claude Opus 4.8 operates a computer, working from images that your application sends to it. Claude Opus 4.8 supports it under two identifiers, listed in the next two entries.

**`computer_toolset_20260801`.** A toolset that provides computer use and is supported by Claude Opus 4.8.

**`computer_20251124`.** A tool version for computer use, also supported by Claude Opus 4.8.

**`browser_toolset_20260801`.** The identifier of the browser use tool. It is meant for tasks that take place inside webpages, and Claude Opus 4.8 supports it alongside computer use.

**Maximum resolution.** The upper limit on image resolution for computer use with Claude Opus 4.8, which is 2576px / 3.75MP. The capability is not tied to a single image size. It works across resolutions up to that ceiling.

**1080p.** The image resolution at which internal computer use testing showed a good balance between performance and cost for Claude Opus 4.8.

**720p and 1366×768.** Two lower-cost resolutions that still give strong performance. They are the options to consider when a Claude Opus 4.8 computer use workload is particularly sensitive to cost.

**Effort.** A parameter that trades the model's capability against speed and token spend. Trying different effort settings is a second way, besides resolution, to tune how Claude Opus 4.8 behaves in computer use. The ideal settings depend on the use case, so find them by running your own tests.